**Reading a tool's output and failure flag in a Ruby MCP client**

To learn whether an MCP (Model Context Protocol) tool failed, check its `isError` flag instead of expecting an exception. The Ruby tutorial client reads that flag with `result.dig("result", "isError")` and pulls the output with `result.dig("result", "content")`, a list of blocks from which only the text is forwarded to Claude. The `result` value comes from `@mcp_client.call_tool`.

```ruby
result = @mcp_client.call_tool(name: tool_use.name, arguments: tool_use.input)
tool_result_content = result.dig("result", "content")
result_text = if tool_result_content.is_a?(Array)
  tool_result_content.filter_map { |content_item| content_item["text"] }.join("\n")
else
  tool_result_content.to_s
end
```